# Decision Guide: Artifact or File in Claude?

Claude can deliver a deck, a document or a spreadsheet in two ways. An **artifact** is the work product made in the conversation and opened beside the chat, and several kinds have their own editors. A **file** is created in the file format itself, such as a PDF. The choice depends on where the work will go next.

**Will you present the deck or export it later?** Choose Claude Slides. The deck can be presented in Claude, downloaded as PowerPoint or PDF, or exported to Google Slides.

**Will colleagues review the text together?** Choose Claude Docs, a document that your team reads, comments on and edits in place with Claude.

**Do several people need to work on the same numbers?** Choose Claude Sheets, a spreadsheet with formulas that you, your team and Claude edit together. It is in beta on paid plans.

**Is the group still mapping out ideas?** Choose Claude Whiteboards, a shared board for you, your team and Claude. It too is in beta on paid plans.

**Do you need a small working tool instead?** Ask for a planner or a calculator. A request that fits none of the kinds with a dedicated editor becomes an interactive artifact, which Claude builds for you to use right there.

**Is the format itself the requirement?** Ask for a file. A spreadsheet for Excel, a PDF to send on and a deck to open in PowerPoint are the typical cases. Claude creates the file, and you can download it, open it in Google Drive, or open it in the app that owns that format.

A budget shows the difference. A team on a paid plan that wants to keep revising it jointly with Claude uses Claude Sheets, while a person who needs it in Excel asks for the file.